The `servers` array is the top-level field in the JSON that the MCP Registry API returns for a search at `/v0.1/servers?search=<server-name>`. When a Model Context Protocol (MCP) server has been published successfully, its metadata shows up inside that array. A search for `io.github.my-username/weather` gives a result of this shape, with the other fields elided:

```text
{"servers":[{ ... "name":"io.github.my-username/weather" ... }]}
```

The MCP Registry is currently in preview and may see breaking changes or data resets before general availability.